**I'm new to this and want to hand my agent a small project: some TypeScript, a YAML config, a CSV and a README. Will it cope with that mix?**

Yes, Claude Managed Agents (currently in beta) handles all four. The file types an agent can work with in its session sandbox include:

- Source code: `.py`, `.js`, `.ts`, `.go`, `.rs` and other languages
- Data files: `.csv`, `.json`, `.xml` and `.yaml`
- Documents: `.txt` and `.md`

Your TypeScript falls under source code, the YAML and CSV are data files, and a Markdown README is a document. These groups are illustrations, because the agent can work with any file type. To mount the whole project, give each uploaded file its own entry in the `resources` array when you create the session.